**Q: When does the twelve-month deprecation clock start for an MCP feature? On the date of the proposal?**

It starts when the specification revision is released. SEP-2596 (created 2026-04-17), which sets the Model Context Protocol's feature lifecycle policy, counts the twelve-month minimum from that release and not from the date of the deprecation SEP, the proposal that retires the feature. The reason is observability: SDK authors and implementers already track revision releases, so the deprecation window runs on a clock they are watching anyway. The features that were already described as deprecated before the policy existed, the HTTP+SSE transport and two `includeContext` values, were given their own transition schedule instead of a clock tied to a future release.